**One MCP tool in my Claude Code Desktop scheduled task has no "always allow" button, and the run hangs on it every time. Can I pre-approve it?**

Not through "always allow", if the tool is marked `requiresUserInteraction`. MCP tools carrying that mark prompt on every call and don't offer an always-allow option. The usual preparation of clicking **Run now** and selecting "always allow" for each prompt does nothing for them, and any scheduled run that calls such a tool stalls each time.

To get a stalled run moving, open the task's detail page, click the run's row in the **History** list, and answer the prompt in that session. Expect to repeat this on every run that calls the tool.